**"API version" as the Anthropic PHP SDK applies it**

The API version is something every Claude API request uses. With the Anthropic PHP SDK, the installed major version determines it: requests use whichever API version was current on the release of that major version. It follows that adopting a new API version is done by upgrading the SDK to a new major version. As an example of the pairing, SDK 1.0.0 is the first to use `2026-10-21`.